**Credit purchase receipt (Claude API, prepaid billing)**

A credit purchase receipt documents one purchase of usage credits by an organization that uses prepaid billing for the Claude API. Anthropic issues a receipt for each purchase. That includes purchases made automatically by auto-reload as well as those a person makes. An organization that buys credits three times, once by hand and twice through auto-reload, receives three receipts.